**Q: I thought `sshHostAllowlist` was the only knob for SSH sessions in Claude Desktop on 3P. Is there really nothing for restricting file downloads?**

There is a dedicated setting: `remoteFileDownloads` limits file downloads for SSH remote sessions in Claude Desktop on third-party (3P). In such a session, the Claude Code engine runs on a remote host, so users can work on code that lives on a development server, a build box, or a cloud workstation without copying it to their device. The two settings do different jobs. `sshHostAllowlist` decides which hosts users can connect to and turns the feature on, while `remoteFileDownloads` is the one to set when you want to limit downloads. SSH remote sessions on 3P need Claude Desktop 1.40609.0 or later.